A startup founder is deciding how much it matters which model each agent uses, and she wants to know where the money in a wiki build goes. In the knowledge-wiki quickstart of anthropics/claude-quickstarts, the extractors and the analyzers read the whole corpus, and these two kinds of agent are most of the cost. Both run on `claude-haiku-5-5` by default. Their models are controlled by two environment variables: `COOKBOOK_BUILD_MODEL` sets the extractors (along with the resolver), and `COOKBOOK_CONSOLIDATE_MODEL` sets the analyzers (along with the organizer). Whatever she picks, the notebook prints a list-price estimate for the chosen corpus before the build, in the cell that creates the agents, and stops if that estimate is over `BUDGET_USD`.